**How can I see who asked for a particular connector in my organization?**

*Q: We have a pending connector request and I'd like to know which people are behind it before deciding. Does the Anthropic TypeScript SDK expose that?*

A: Yes, through a beta method nested under connector requests. Pass the directory connector ID as the first argument to `client.beta.organization.connectorRequests.requesters.list`:

```ts
const requesters = await client.beta.organization.connectorRequests.requesters.list(
  directoryConnectorID,
  { ...params },
);
```

Under the hood this sends GET /v1/organizations/connector_requests/{directory_connector_id}/requesters. The return type is `BetaConnectorRequestRequestersPageCursor`. Note that the request is identified by `directoryConnectorID`, the same identifier that `connectorRequests.retrieve`, `approve` and `deny` take.